Creating a document in claude.ai involves no Skill configuration by the user, because the relevant capabilities are already active at that moment. They are Anthropic's pre-built Agent Skills, ready-made packages of instructions and resources for PowerPoint, Excel, Word and PDF work. Alongside them, claude.ai also accepts custom Skills that users write themselves.